**Q: I keep mixing up `enrichment.py` and `serialization.py` in the commerce-agents merchant package. What does each one do?**

Both are modules of `merchant_agent`, the core package at `merchant-agent/core` in Anthropic's anthropics/commerce-agents, and they have different jobs.

`enrichment.py` resolves metric picks to session values, joins digest items to records, and builds the preview from the staged record. It also handles partial payloads while streaming.

`serialization.py` builds the tool-result payloads: the search header, the listing record with variant rows, the pricing context, and alerts.

A question about how the preview of a staged change is built therefore leads to `enrichment.py`, while a question about how a listing and its variant rows appear in a tool result leads to `serialization.py`.